Section 8.2 of the clinical trial protocol template in the anthropics/healthcare clinical-trial-protocol skill sets the level of detail for safety procedures. The protocol gives a high-level discussion, and detailed information can go in a MOP or SOP, the companion documents the template uses for procedural detail. The timing of procedures at each study visit is captured in Section 1.3, Schedule of Activities (SoA), so time points need not appear in 8.2. Writers also note approaches that decrease variability, such as centralized laboratory assessments, and indicate where appropriate that qualified personnel will perform the procedures.